# Worked example: offboarding an engineer from a Claude Console organization

Priya is leaving, and her team will remove her from its Claude Console organization with the Admin API, the programmatic interface for members, workspaces, invites, and API keys. She created four keys. Because the effect of a removal depends on key type, the team goes through them one at a time.

**Key 1: her personal key, which also runs a nightly script.** A personal key stops working once its user is out of the organization. The nightly script would break, so it needs a different key before her last day.

**Key 2: a service account key for the deploy pipeline.** This key acts as a service account, a non-human identity. Priya's removal has no effect on it, although she was its creator. It would stop only if the service account were archived, so the team leaves that account alone.

**Key 3: a workspace API key for a staging app.** Workspace API keys go on working after a user is removed. Priya has a copy of this one, so removing her does not cut off its use. The team switches the app to a new key and then handles the old one separately by changing its status, one of the three things the Admin API can do to an existing key along with reading and renaming.

**Key 4: her key in the Claude Code workspace.** Keys there are bound to the member who created them. This one stops working when she is removed and needs no further step.

Of the four keys, two end with her membership and two remain active.